**Handling non-numeric, out-of-range or surplus indices from a reranker**

Code that looks up documents by numbers taken from Claude's reply can guard against three problems: an item that is not an integer, an index past the end of the list, and more indices than requested. The Claude Cookbook guide on retrieval augmented generation (July 2, 2024) covers the first by catching `ValueError` around `int(idx.strip())` and continuing. Two further Python lines cover the rest, with `results` as the candidate list and `k` as the limit:

```python
relevant_indices = [idx for idx in relevant_indices if idx < len(results)]
reranked_results = [results[idx] for idx in relevant_indices[:k]]
```

All three checks live in `rerank_results`.